A developer at a travel company wants to pull up everything that followed from one customer's booking request, first for a single agent and later across several cooperating ones. Anthropic's Zero Trust guide for AI agents covers both stages under traceability. At the Foundation tier, the system generates a unique request ID for each user request, propagates that ID through all resulting agent actions, and allows logs to be filtered by request chain. At the Enterprise tier, it adds distributed tracing across multi-agent workflows, implemented with OpenTelemetry or similar standards for cross-agent tracing. That tier also captures timing and dependency information and visualizes how requests flow across agent boundaries. Both link agent actions to the events that triggered them.